More than 200 MCPs, meaning Model Context Protocol connections, along with a catalog of skills, are made available to employees and to agents through approved access on one platform in the Claude Marketplace. The aim is real work done inside the business systems that are already in use. Runlayer, which is powered by Claude, offers this under the name Skills and Connectors.